Lucas is planning an app that includes a Zoom chat bot, some meeting management and an embedded video feature. He assumed one sign-in method would serve the whole thing and asks which one to set up.

With Zoom Rivet, a Node.js/TypeScript library of per-area module clients, there is no single answer, because the auth model depends on the module. The rivet-sdk skill in the partner-built Zoom plugin (anthropics/knowledge-work-plugins) assigns them this way:

- Chatbot uses Client Credentials.
- Team Chat, Meetings, Phone, Accounts and Users use User OAuth or S2S OAuth.
- Video SDK uses JWT auth for the Video SDK API.

Lucas therefore needs three models. His bot uses Client Credentials, his meeting management uses either User OAuth or S2S OAuth, and his video feature uses JWT auth.